**Turning on ZDR for our only Google Cloud project**

*Q:* All our end customers share a project on Claude Models on Google Cloud (Google managed). A few have been approved by Anthropic for zero data retention (ZDR), and the rest are pending or never applied. Can ZDR go on for that shared project?

*A:* No. Keep ZDR off any Google Cloud project that serves end customers who aren't approved. ZDR there can cover the whole project, and Anthropic's approval determines which end customers may use it on Covered Models. Ask your account team how to send the approved customers' traffic. Contact them before you accept the Platform Zero Data Retention terms as well, since access might need setting up first.